**Q: IT says they've finished setting up Microsoft 365 for Claude. What do I do now, and will it work on my phone?**

With the admin setup complete, connecting a work or school account to Claude's Microsoft 365 connector takes three steps:

1. Find Microsoft 365 in the list and click "Add."
2. Choose "Work or school account" if Claude asks which type you have.
3. Sign in with that account when prompted.

It works on your phone too. After Microsoft 365 is connected to your Claude account, you can also use it in Claude for iOS and Claude for Android. Don't pick "Personal account" in step 2, since a work or school account can't sign in through that option.